While building a comparison table, a technology journalist asks whether the models in Anthropic's browser attack test all ran under the same reasoning settings. They did not. In the August 2026 results for Anthropic's initial prompt injection evaluation, published with the general availability of Claude in Chrome, Claude Opus 4.5 was run with extended thinking, because it does not support Anthropic's newer default of adaptive thinking. Sonnet 5, Opus 5 and Fable 5 were run with adaptive thinking at medium effort. The setup also differs from the earlier round: the results in Anthropic's November 2025 blog post were run without extended thinking enabled. Because thinking cannot be disabled for Fable 5, Anthropic reported thinking-enabled results in August 2026.